Catching a broken prompt cache in a Claude app takes observation, because invalidation is typically silent. Two skills are involved. The first is recognizing the pattern of a healthy cache loop, which gives a baseline for comparison. The second applies once reads have fallen: identifying exactly what invalidated the cache, such as dynamic content in the cached prefix or a mid-conversation change of top-level effort. Both skills rely on reading the usage fields that the Claude API returns.